**I'm writing a cleanup script for Claude Managed Agents. Which resources can be deleted, and which can be archived?**

It varies by resource, so a single generic cleanup call won't cover everything. In the Managed Agents SDK (beta), five resources offer both `delete` and `archive`: Environments, Sessions, Vaults, Credentials and Memory Stores. In Python or TypeScript, for example, both `client.beta.sessions.delete` and `client.beta.sessions.archive` exist.

Four others are `delete`-only: Session Resources, Files, Skills and Memories. You have `client.beta.sessions.resources.delete` and `client.beta.memory_stores.memories.delete`, with no `archive` counterpart. Note the split inside memory: a Memory Store can be archived, but an individual Memory within it can only be deleted. Your script also needs a separate path for Agents and Session Threads, which have `archive` but no `delete`.